**Q: I pass `skillID` as the second argument to `client.Beta.Skills.Versions.Get`, same as I do for `Versions.List`. That's right, isn't it?**

That string is the wrong one, and since both are strings, the compiler won't catch it. In the Anthropic Go SDK's beta skills API, `Versions.Get`, `Versions.Delete` and `Versions.Download` expect the `version` string right after `ctx`, followed by their params struct: `BetaSkillVersionGetParams`, `BetaSkillVersionDeleteParams` or `BetaSkillVersionDownloadParams`. `Get` calls GET /v1/skills/{skill_id}/versions/{version} and returns `*anthropic.BetaSkillVersion`. `Delete` sends DELETE to the same path and returns `*anthropic.BetaDeletedSkillVersion`.

```go
// getParams is your anthropic.BetaSkillVersionGetParams
v, err := client.Beta.Skills.Versions.Get(ctx, version, getParams)
if err != nil {
	return err
}
_ = v
```

Only `Versions.New` and `Versions.List` take the skill ID in that position.